Getting an artifact, page or project online through Claude, and then having Claude check, debug and configure it, is the job described for one plugin on the Claude marketplace. The trigger phrase given in its listing is "Deploy this to Nimbus Land", and the plugin is called Nimbus Land. By the listing's account, saying that phrase leads Claude to publish the work first and handle the checking, debugging and configuration afterward.